"If I fix a typo in claude.ai, will the brokers see it right away?" an administrator asks the developer who maintains a real estate firm's listing-writer plugin. The organization-owned plugin is pinned, meaning held on a chosen version.

For Claude Enterprise plugins, the answer depends on where the pin was last set and on the newest version before her save:

- Pin last set through the Plugins API: her version is stored and not served until someone chooses it.
- Pin last set in claude.ai, and the newest version was the served one or a waiting one (stored pending its content scan): her version might become served with nobody choosing it, and `served_version_pinned` stays `true`.
- Pin last set in claude.ai, and the newest version was another one, such as an unserved upload: hers is stored until chosen.

A pin set through the API before November 8, 2026, counts as set in claude.ai.